**Q: I stopped a background subagent but its row is still sitting below the prompt in Claude Code. How do I get rid of it?**

Select the row and press `x`, or simply let it expire. When a background subagent fails, or when you stop it, Claude Code keeps its row in the subagent panel below the prompt input for 30 seconds. Pressing `x` on the selected row clears it sooner than that.

The lingering row is specific to those two endings. A background subagent that finishes successfully has its row removed from the panel immediately, so a row that stays after the subagent ended tells you it either failed or was stopped.